A publisher has two agents on a self-hosted Claude Managed Agents server: a fact-checker that should read only a few reference sites, and a trends scout that should roam more widely. The developer worries that one server switch for web access will give both agents the same reach.

Turning on web tools with `web_tools.enabled: true` makes `web_search` and `web_fetch` available to agents, but it doesn't override what each agent is configured to read. Once the tools are on, each agent's own web search and web fetch restrictions determine what it can read, as on the hosted Claude Managed Agents service. So the developer turns on the tools in the settings file, applies the change, and gives the fact-checker narrow restrictions of its own while the scout keeps broader ones.